**Q: My Go requests for structured outputs used to carry output_format, and after upgrading the SDK I'm seeing output_config. What happened?**

You crossed version 1.20.0. The Anthropic Go SDK (anthropic-sdk-go) first supported structured outputs as a beta in version 1.18.0, released on 2025-11-14. Version 1.20.0, released on 2026-01-29, then added support for Structured Outputs in the Messages API, and it migrated the message format to be sent in `output_config` rather than `output_format`.

So `output_format` reflects how the format was sent before 1.20.0, and `output_config` is where the Go SDK has sent it since that release. Examples that show `output_format` reflect the way things worked before the January 2026 migration.